**Token counting, Google auth and messages on cloud platforms in anthropic-sdk-typescript**

Counting tokens on Vertex became possible with Anthropic's TypeScript SDK on 2024-12-17, in version 0.33.0. Overriding Google auth for Vertex goes back to 2024-03-19 and version 0.19.0, the release that also noted the end of the Vertex API's private beta. For Bedrock, the messages API was added on 2024-03-04, in version 0.16.0.